A bare domain such as `example.com` is enough for the MCP Inspector CLI to test how Server Cards (JSON descriptions of remote MCP servers) are hosted, because it looks up `https://example.com/.well-known/ai-catalog.json`. A card's own URL works too, as does any URL ending in `/.well-known/ai-catalog.json`. Only 20 catalog cards get examined, and later ones show as skipped. No connection to the MCP server is made, and each check gets a result in the report from `server-card/check`.

```bash
mcp-inspector --cli --method server-card/check example.com --format json
mcp-inspector --cli --method server-card/check https://example.com/mcp/server-card
```